**How to set up and adjust the IP Legal plugin**

IP Legal, found in the Claude marketplace at claude.com/marketplace/plugins/ip-legal, covers intellectual property (IP) work: first-pass trademark clearance, freedom-to-operate triage, initial patentability screening of invention disclosures, open source compliance checks, IP clause review, and tracking of registrations and renewal deadlines. Cease-and-desist letters and DMCA takedowns are drafted and triaged whether the user is sending or responding.

1. **Create the practice profile.** On first install, run the `cold-start-interview` skill. It interviews you to learn your IP practice and then writes a record of it, called the practice profile. The skill applies when the profile is missing or still contains placeholders, and it is also used for re-onboarding.

2. **Make single changes with `customize`.** When one thing in the profile needs to change, you do not have to repeat the whole interview. The `customize` skill guides the edit. Items it can adjust include risk posture, escalation contacts, portfolio scope and brand protection strategy.

3. **Read the deadline report.** The plugin includes `ip-renewal-watcher`, which is a scheduled agent. It reads the IP portfolio register, computes what is due and posts a ranked deadline report. The default schedule is weekly, and the report goes to the channel named in configuration under `~/.claude/plugins/config/`.